**Two conditions that thin out progress updates**

Progress updates, the short `thinking`-block notes that introduce tool calls on Claude Platform (beta), become less frequent under two conditions. The first is a higher effort setting on the request. The second is a long chain of tool calls. Both apply to the models that support the feature: Claude Fable 5.2, 5.1 and 5, Claude Mythos 5.2 and 5.1, Claude Opus 5.6 and 5.5, and Claude Sonnet 5.6 and 5.5. A tool call has at most 1 update before it, and Claude can skip any of them.